Mapping new single-cell data with scArches (single-cell architecture surgery) requires a model that starts from the reference's weights. As the scvi-tools skill in Anthropic's bio-research plugin describes it, the decoder of this query model is the part fine-tuned for the query; the architecture and encoder weights carry over from the reference, with the encoder weights frozen by default. The call that builds such a model is `scvi.model.SCVI.load_query_data`.

```python
query_model = scvi.model.SCVI.load_query_data(adata_query, reference_model)
```